# Choosing a Flag for `ant apply`

`ant apply`, available in the `ant` CLI from version 1.30.0, keeps Claude API resources in sync with files and tracks them in a lockfile named `claude-lock.json`. Most runs need no special option. These situations each call for a particular flag.

**Someone changed a resource outside the files.** If an agent was edited, archived or deleted elsewhere, for example in the Claude Console, the plan is refused. `--force` applies anyway.

**A file was removed from the repository.** The resource is still in the lockfile although nothing declares it. `--prune` removes such resources. The two flags address opposite drifts: `--force` deals with changes made to the resources, and `--prune` deals with declarations that have gone away.

**A skill from GitHub should pick up newer content.** A skill referenced by GitHub URL stays at the commit stored in the lockfile. `--upgrade` resolves the URL again.

**The same project targets more than one organization or workspace.** By default the command searches upward from the current directory for a lockfile. `--lock-file <path>` names one directly. Keep a separate lockfile per organization or workspace, because a lockfile whose organization or workspace differs from that of your credentials is refused.

**The plan is too terse.** `--verbose` (short form `-v`) lists unchanged resources and shows complete field values.

| Need | Flag |
| --- | --- |
| Override an outside change | `--force` |
| Remove undeclared resources | `--prune` |
| Refresh GitHub-hosted skills | `--upgrade` |
| Select a lockfile | `--lock-file <path>` |
| See more of the plan | `--verbose`, `-v` |